**`index` and `custom_id` in the batch `fallbacks` error**

`{index}` and `{custom_id}` are the two placeholders in this 400 `invalid_request_error` from the Claude API:

```text
requests[{index}] (custom_id='{custom_id}'): The `fallbacks` parameter is not supported for batch requests.
```

The first gives the request's position in the batch, and the second gives its `custom_id`. Both identify the request that set `fallbacks`, the field for server-side fallback, a beta feature that retries refused requests on another model and that batches don't support. The whole batch is rejected until the field is removed.